**Q: We route some traffic through a gateway alias, and the cost in our Claude Desktop status line looks too low for those sessions. Why would that be?**

An unpriced model is a likely cause. In Claude Desktop on third-party (3P), the program behind the status line (the custom text above the message box) receives the session's estimated cost as `cost.total_cost_usd`. A model ID that Claude Desktop can't match to a Claude model, such as an opaque gateway alias, adds nothing to that sum. Nothing in the JSON input tells your program that the sum is partial.

To have the alias counted, give that model ID a rate in the `inferenceModelPricing` key. The rate isn't retroactive: only usage after you add it counts. If a session has used only models with no price, `cost` is left out of the input entirely.